Five formatting rules keep the charts of an equity research report uniform: 300 DPI resolution; a professional color scheme; clear labels, legends and titles; figure numbers, for example "Figure 5 - Company Timeline"; and source citations placed at the bottom. In the sample code, such a citation reads "Source: [Firm] estimates". The rules apply to every chart produced in Task 4 of Anthropic's initiating-coverage skill in anthropics/financial-services.